An older runbook at a surf-forecast startup says its services prove who they are "through CyberArk," and the developer adding a Claude-written daily outlook wants to reuse that proof instead of pasting a secret into the deployment.

CyberArk is now called Idira. Its Secrets Manager includes Secure Workload Access (SWA), which is Idira's implementation of SPIFFE. SWA gives the forecast service a SPIFFE ID and issues it a JWT-SVID, a short-lived JSON Web Token that carries the ID.

On Claude Platform, the matching feature is Workload Identity Federation (WIF). The service presents its SWA-issued JWT-SVID, exchanges it through WIF for an Anthropic access token, and uses that access token to call the Claude API. On the Anthropic side, the workload needs a federation issuer, a federation rule and a service account. The SWA Agent must also be running on the service's host.